When reasoning is cut short on Claude Opus 5.6 or Claude Sonnet 5.6, no summary of it comes back, and turning streaming off doesn't change that. The interruption can be an error, a refusal, or a limit such as `max_tokens`. Since both models send a summary only once the reasoning finishes, the affected `thinking` block in the Claude API response is left with no summary, even under `display: "summarized"`.